The member sign-out endpoint of the Admin API, `POST /v1/organizations/users/{user_id}/sign_out` (beta, Claude Enterprise), ends the member's OAuth tokens that were issued for the calling organization. Which app holds a token makes no difference: Claude Code and third-party apps are treated alike, and they must sign in again. A token almost always stops working immediately. The longest it can continue to work is one hour.